**When do I have to state the image format in the Rust SDK for Claude? Some constructors seem to want it and one doesn't.**

It depends on where the image comes from. In the Anthropic Rust SDK (in beta), `ImageBlockParam::from_bytes()` and `ImageBlockParam::from_base64()` take two arguments: the data, then a media type such as `Base64ImageSourceMediaType::Png`. `ImageBlockParam::from_url()` takes the URL alone. For a file on disk, read it with `tokio::fs::read()` and give the bytes to `from_bytes()`:

```rust
let chart = tokio::fs::read("chart.png").await?;
let question = MessageParam::user([
    ImageBlockParam::from_bytes(chart, Base64ImageSourceMediaType::Png).into(),
    ImageBlockParam::from_base64("iVBORw0KGgo=", Base64ImageSourceMediaType::Png).into(),
    ImageBlockParam::from_url("https://example.com/photo.jpg").into(),
    ContentBlockParam::text("Describe each image."),
]);
```